**Questions and Answers: Multi-Meeting Analysis at tl;dv**

*What did tl;dv's customers receive once Claude was integrated?*
According to the Claude case study on tl;dv, a meeting intelligence platform, simple meeting summaries gave way to customized reports. These reports identified trends across weeks' worth of meetings at once and included concrete recommendations.

*How many meetings could a sales manager review together?*
Up to 30. tl;dv's Claude-powered sales playbook monitoring system lets managers track team performance across that many meetings at once, spot areas for improvement and provide data-driven coaching through a dashboard.

*How did sales teams respond?*
Raphael Allstadt, tl;dv's co-founder and CEO, said they showed significant interest, because the feature scales coaching that would earlier have taken hours of manual effort.

*Did tl;dv intend to go beyond 30 meetings?*
Yes, as a future aim. The company looked forward to using Claude's expanding capabilities, especially longer context windows (the amount of material a model can consider at once), for more comprehensive analysis that would go from 30 meetings to hundreds at a time. The case study presents this as something ahead, not as a feature already delivered.

*What was the longer-term vision?*
Allstadt envisioned AI changing how organizations onboard people and transfer knowledge. "Imagine joining a new company: With a few summaries, you're up to speed on everything you need to know," he said. His second scenario was taking over a customer account and instantly understanding its full context, as if one had served that customer for years. He called this "the future we're building with Anthropic."